To collect everything an agent writes during a Claude Managed Agents (beta) session, a C# client watches the event stream for one event type and pulls the strings out of it. The content items are unwrapped with `Select(b => b.Value)`, narrowed with `OfType<BetaManagedAgentsTextBlock>()`, and read through `Text`. The event type to match on `e.Value` is `BetaManagedAgentsAgentMessageEvent`.

```csharp
List<string> transcript = [];
await foreach (var e in stream.Enumerate())
{
    if (e.Value is BetaManagedAgentsAgentMessageEvent message)
        foreach (var block in message.Content.Select(b => b.Value).OfType<BetaManagedAgentsTextBlock>())
            transcript.Add(block.Text);
}
```